Oluwaseun's support bot looks up order history each time a customer submits a prompt, and the lookup can take close to a minute. A similarly slow step that runs before tool calls finishes without trouble, yet this one keeps timing out.

The difference comes from per-event defaults in the Python Agent SDK. `HookMatcher`, the dataclass that ties callbacks to events or tools, has a `timeout` field measured in seconds. When it is omitted, the default is 600 seconds for most events but 30 seconds for `UserPromptSubmit`, the event called when a prompt is submitted. Setting `timeout` on the matcher used for that event gives the lookup more room:

```python
async def lookup_orders(input, tool_use_id, context): ...

matcher = HookMatcher(hooks=[lookup_orders], timeout=90)
```

The value 90 here means 90 seconds, not milliseconds.